**I'm new to the AdvisorWorld Reference Data plugin for Claude. I assumed I could give it whatever rough details I have and it would always produce a state income tax estimate. Is that how it works?**

No, the estimate comes with a condition. The plugin's Claude marketplace listing says it can estimate U.S. state income tax "when required inputs are substantiated," so an estimate depends on the needed inputs being backed up. Estimation is also only one of its jobs. AdvisorWorld Reference Data can compare jurisdictions, such as one state against another, and it can inspect the versions and coverage of its datasets, which shows which edition of the data is in use and what that data includes. The listing describes its output as reference information rather than tax or legal advice.